**Limiting who can use Claude in Slack before launch**

*Q: I'm an Owner setting up Claude Tag for our Slack workspace. I figured I'd have to go live for everyone and tighten access afterwards. Is there a way to restrict it first?*

A: Yes, you can do it during setup. In the Claude Code 2.1.359 release (January 5, 2027), Claude Tag added a "Who can tag Claude" choice to the launch step of Claude Tag setup for Slack. The choice exists so that Owners can limit who can use Claude before it goes live. When you reach the launch step, make your selection under "Who can tag Claude" and then finish launching, so the limit is in place from the start.